**`request blocked: federated connections work only in agent sessions`**

In Claude Tag, this text is the start of the reason Claude reports alongside an HTTP 403 status:

```text
request blocked: federated connections work only in agent sessions
```

It identifies where the request originated: a personal session. A direct message with `@Claude` is one example of a personal session. Federated connections, including AWS role connections, aren't usable from there, so the request is blocked.